**Our agent has a big pile of tools, and routing logic is eating our time. How did Pendo handle this with Claude?**

Pendo has a very large tool set, and it collects billions of data points daily, trillions in total. Zain Lakhani, Pendo's Chief AI Officer, said the company needed its agent to manage its own tool searching and routing across more than 150 tools without Pendo defining every decision path. With other providers, Pendo had to build that routing logic itself. With Claude, he said, Pendo gave it 150 tools, told it "Here's what to call when," and it handled the job. Lakhani cited this among the reasons Pendo was confident enough to run its Novus product on Claude Managed Agents.